A `PreToolUse` hook can fail, for example by timing out, and leave a tool call with no decision. In a Claude Code self-hosted environment (public beta, Team and Enterprise plans), the runner that executes cloud sessions on your machines counts these runs, provided it and its session child process are on v2.1.345 or later. Labels show whether the call was blocked as a result (`call_refused` is `true`), whether the hook came from managed settings (`tier` is `managed`), and why it failed (`reason`, such as `timed_out`). Prometheus reads this as `claude_code_self_hosted_runner_hook_no_verdict_total`.